Setting up a model's starting instructions before the first user turn is a job for a field outside the `messages` array. A developer who opens that array with a system-role entry has built a request the Claude API does not allow, even on a model such as Claude Opus 5.5 that accepts `role: "system"` messages later in a conversation. The JSON shape to use puts those instructions in top-level `system`:

```json
"system": [{"type": "text", "text": "<initial prompt>"}],
"messages": [{"role": "user", "content": "..."}]
```